A data analyst set up Claude Desktop on her work laptop months ago, entering the company's inference provider details herself under **Developer → Configure Third-Party Inference…**. This morning she can view that window but can't change anything, and her own values no longer seem to apply. IT announced a managed rollout yesterday.

The app is working as designed. A managed source is configuration that an administrator deploys: a macOS profile, Windows registry policy, or `/etc/claude-desktop/managed-settings.json` on Linux. When a managed source sets any Claude Desktop key other than app-behavior keys, three things happen. The managed configuration takes effect, the in-app configuration window becomes read-only, and locally authored values in `configLibrary/` are ignored. Editing files in that folder won't bring her settings back, so she asks IT to put the change she needs into the deployed configuration.